**Decision Guide: Which Create Listing for Etsy Skill Writes the Listing?**

Four skills in Create Listing for Etsy, a Claude marketplace plugin, produce listing text. The right one depends on what the seller starts with and what the buyer receives.

**Does the buyer receive files instead of a parcel?** Choose digital-listing. It creates an Etsy listing for a digital download, such as a printable, template, pattern, SVG or planner. The listing carries clear file details and no shipping.

**Is the product similar to one the seller already lists?** Choose copy-a-listing. It builds a new Etsy listing from an existing one of the seller's own, carrying over the facts, photos, options and personalization while supplying new text. A request to duplicate or clone a listing points here.

**Does the seller work with Printify or print on demand?** Choose printify-listing when the goal is better listing text. It writes an Etsy title, 13 tags and a description for a Printify product, then puts them back on the product in Printify.

**Is the starting point a product photo or a few facts?** Choose listing-from-photo. It creates a complete Etsy listing with a title, 13 tags, a description and a category, and it saves the listing as a draft after approval.

Two of these skills differ in where their work ends up. The text from printify-listing returns to the product in Printify, while listing-from-photo ends with an approved listing saved as a draft.